**Does Claude model migration look at prompts, or only at API code?**

*I figured `/claude-api migrate` just fixes parameters, and that my prompts are outside its view. We have a lot of tuned wording about brevity and when to call tools.*

Prompts are in view. The `migrate` subcommand of the `claude-api` skill, bundled with Claude Code, includes prompt-behavior tuning when it moves code to a newer Claude model. It flags four kinds of prompt that might behave differently on the target model: length control, tool triggering, subagents, and instruction following. Your brevity and tool-calling wording falls under the first two. Prompts that control length also typically appear on the final checklist of things to verify yourself.